**Is it true that any Claude user can get Claude Cowork? And is there training for beginners?**

Both are true. Anthropic states in "How people are using Claude Cowork" that Claude Cowork is available to all Claude users. For people getting started, it offers a course called "Introduction to Claude Cowork." The product extends the agentic capabilities of Claude Code to the chat interface people already use to talk to Claude, and Anthropic reports that people turn to it for tasks such as drafting status updates, building slide decks and condensing research into a single report.